A purchasing specialist has department heads asking when they can start using the AI tool that was just approved. She would like the buying process to move faster, and she would prefer not to chase yet another separate invoice.

Jamf's route is relevant to her. According to Anthropic's case study, Jamf, the company that manages and secures Apple devices for more than 70,000 customers, chose to procure Claude Enterprise via AWS Marketplace. It had two stated reasons: accelerated procurement cycles and consolidated billing. The case study says this enabled Jamf's teams to access Claude Enterprise capabilities sooner. Claude Enterprise was the tool Jamf selected for its entire workforce, and AWS is listed as the partner in the case study, which is titled "How Jamf reached 89% active usage in eight weeks with Claude Enterprise in AWS Marketplace."